**Q: How does a Claude Managed Agent know when it's finished?**

An Outcome defines what "done" looks like. In Claude Managed Agents, as the launch-your-agent skill lays it out, an Outcome consists of a `description`, a rubric, a grader and an iteration bound, `max_iterations`. It reaches the session as an event of this type:

```
user.define_outcome
```

The skill derives the Outcome from its interview questions about what done means and what evidence exists. It stores the result in three build-kit files: `outcome.md`, `first_prompt.txt` and `kickoff.json`. The skill's default starting point uses an Outcome kickoff with a text rubric and `max_iterations: 3`.